**Q: At startup I was going to fire a test request with a mid-chat system message and see whether it errors. Good feature detection?**

Don't detect it that way. For mid-conversation `role: "system"` messages in the Claude API (operator instructions appended to `messages[]`), catching an error is the wrong signal. Decide before sending, using two things your code already knows: the model ID and the platform it's calling.

On the model side, support covers Claude Opus 4.8, 5, 5.5 and 5.6, Claude Fable and Claude Mythos 5, 5.1 and 5.2, Claude Sonnet 5.5 and 5.6, and Claude Haiku 5.5, but not Claude Sonnet 5. Pair that list with platform availability. Where the feature isn't supported, place the instruction in a user-turn `<system-reminder>` block, keeping in mind that such text can be forged.